During the day a staff member watches a bakery wholesaler's ordering agent, and at night it runs alone. When it stops to ask whether a step may proceed, the developer needs to send back a yes or no that points at the right step.

Claude Managed Agents takes that answer as a `user.tool_confirmation` event. In the TypeScript SDK, `tool_use_id` is the ID of the tool-use event whose `evaluated_permission` is `"ask"`, and `result` is `"allow"` or `"deny"`:

```typescript
await client.beta.sessions.events.send(session.id, {
  events: [
    {
      type: "user.tool_confirmation",
      tool_use_id: event.id,
      result: (await approve(event)) ? "allow" : "deny",
    },
  ],
});
```

`approve()` is not part of the SDK. The developer writes it to ask a person or to apply the wholesaler's own rule. By day it can prompt the staff member, and at night, with no one watching, it returns false so the call is denied. It must never allow every paused call.